Claude Desktop on third-party, abbreviated 3P, is a way for an organization to run Claude Desktop in which model inference is routed through a provider that the organization configures. The provider is chosen with the `inferenceProvider` setting. On December 10, 2026, Anthropic announced two new providers for it: Claude Platform on AWS and Claude Models on Google Cloud (Anthropic managed).